To choose a fix for tool context bloat on Claude Platform, first find where the tokens go. If too many tool definitions load at the start, the match is tool search. If the agent makes many roundtrips that each return a `tool_result` block of tool output, programmatic tool calling fits. Paying again and again for the same definitions points to prompt caching. A history full of old `tool_result` blocks calls for context editing.